A stronger Claude model at lower effort can turn out to be the cheaper configuration for an app, but only an eval that scores quality lets a team detect this. That is why the two cost procedures order their levers differently on purpose. Teams lacking an eval treat a model swap as their riskiest move and postpone it to the end. Teams that have one explore model and effort combinations near the start, in what is called the model × effort walk.